**All I want is to reword my lead agent's system prompt. Will that update disturb the agent versions under `subagents` or `workflows`?**

Not if the update leaves the lists out. In Claude Managed Agents (beta), the agents named in a `predefined_agents` list are pinned to specific versions, and an update that doesn't send the list keeps the versions already pinned. Pinning works this way for agents listed under `subagents`, which the lead delegates to directly, and for those under `workflows`, which a background workflow run can use.

Things differ when the update does send a list. Any entry with no `version`, such as `{"type": "agent", "id": agent.id}`, is then pinned to that agent's latest version. For a prompt-only edit, omit `predefined_agents` from the request.